Ingrid has inherited a newspaper site's stylesheet, and she needs to change the spacing around one block. The same class turns up in several places, each applying at a different screen width, and she isn't sure which one wins where.

She is meeting the cost of hand-written media queries that Anthropic's October 10, 2025 article "Build responsive web layouts" describes. Media queries are CSS rules that override properties at chosen viewport widths. Writing them manually gives precise control over layout behavior at those widths. The trade-off is that developers maintain duplicate or overridden styles, which become difficult to track across large stylesheets. Even a small example sets `padding` twice:

```css
.container {
  width: 100%;
  padding: 1rem;
}

@media (min-width: 768px) {
  .container {
    padding: 2rem;
  }
}
```

The second declaration overrides the first from 768px upward.